One call out, one response back, even when the first model refuses: that is the goal for an app that wants a second model tried without sending a second request. On Claude Platform the API can perform that retry itself, passing the refused request to another model before the call completes. The feature that does this is server-side fallback, a beta (header `server-side-fallback-2026-07-01`) offered on the Claude API and on Claude Models on Google Cloud (Anthropic managed). A final refusal remains possible after the retry.